Under CMEK, Claude Enterprise's customer-managed encryption keys feature, several products outside the chat window have their data encrypted with the organization's key. These are Claude Code on the CLI (message content included), Cowork in Claude Desktop, Office agents such as Claude for Outlook, Claude in Chrome, and Claude Science. Claude Science is in beta. The Claude Code coverage named here is for the CLI; Claude Code on the web is turned off in CMEK organizations.